**Incident write-up: a manual refresh that emptied half of a Claude prompt cache**

*System.* An appliance-repair assistant calls the Claude Messages API through the Python SDK and uses explicit prompt caching. A cache breakpoint is a `cache_control` marker on a block. A request may carry four, and this assistant uses all of them: one for tool definitions, one for reusable instructions, one for retrieved manuals (the RAG, or retrieval-augmented generation, context) and one for the conversation history. Its system prompt is a list of two text blocks:

```python
system = [
    {"type": "text", "text": instructions, "cache_control": {"type": "ephemeral"}},
    {"type": "text", "text": documents, "cache_control": {"type": "ephemeral"}},
]
```

*What happened.* A job replaced `documents` with revised manuals while chats were still open. The team expected only the manuals to be written to the cache again, but cache writes rose further than that.

*Cause.* In the order tools, instructions, documents, conversation, new documents leave only the first two segments reusable. The conversation history sits behind the documents, so it lost its cache entry along with them.

*What held up.* The rarely changing instructions had their own block ahead of the manuals, so the tools and instructions caches survived the refresh.

*A second risk found in review.* Swapping the manuals in an open chat is an edit to earlier content. On Claude models with preserved thinking, a request that makes such an edit can get a 400 error when it sends thinking blocks back.

*Action.* For conversations on those models, the assistant now leaves the earlier prompt as it was and sends the revised material in a new message.